A plugin author who wants to see how a Claude Code hook checks a file write, vets a Bash command, or loads context at session start can find a working script for each case. File writes are covered by `validate-write.sh`, Bash commands by `validate-bash.sh`, and SessionStart context loading by `load-context.sh`. All three sit in the `examples/` folder of the hook-development skill, which Anthropic publishes in the plugin-dev toolkit of its claude-plugins-official repository.